**What a beta header unlocks**

On Claude Platform, a beta header grants access to an experimental feature or a new model capability before it becomes part of the standard API. The advisor tool shows the mechanism in use. It lets a faster executor model consult a higher-intelligence advisor model in the middle of generation, and its status is beta. A Messages API request that uses it therefore needs the matching header, `advisor-tool-2026-03-01`, alongside the `advisor_20260301` tool in `tools`.